**What options can I put in the query string when listing skills on the Claude API? Are any of them mandatory?**

None are mandatory. The beta List Skills endpoint, `GET /v1/skills`, takes three query parameters, and you can omit all of them:

- `limit` sets the page size, from `1` to `1000`, with `20` as the default.
- `page` carries a pagination token, which you copy from the `next_page` field of an earlier response.
- `source` filters by who created the skill: `"custom"` for user-created skills or `"anthropic"` for Anthropic-created ones.

This request asks for up to 50 user-created skills on one page:

```bash
curl "https://api.anthropic.com/v1/skills?limit=50&source=custom" \
    -H 'anthropic-version: 2026-10-21' \
    -H "Authorization: Bearer $ANTHROPIC_API_KEY"
```